`default_config` sets the defaults for the built-in tools in the `agent_toolset_20260401` entry of a Claude Managed Agents (beta) agent. Below, it enables them with the `auto` permission policy, and `configs` then turns off `web_fetch` and `web_search` by name. With `auto`, a call can pause for approval: answer `deny` when nobody is watching the run, and never answer `allow` to every paused call. Custom tools (`type: "custom"`) can share this `tools` array. In TypeScript:

```typescript
tools: [
  {
    type: "agent_toolset_20260401",
    default_config: { enabled: true, permission_policy: { type: "auto" } },
    configs: [
      { name: "web_fetch", enabled: false },
      { name: "web_search", enabled: false },
    ],
  },
],
```